**A one-year setting, but only a month of history**

A chain of dental clinics has HIPAA readiness enabled in its Claude Enterprise organization and a custom conversation retention period of one year. Its developer requests staff Cowork transcripts from three months ago and gets nothing.

HIPAA readiness changes the storage period for local sessions, which are the conversations on users' machines that the Compliance API returns. Captured content is stored for 30 days from capture, and the usual 6-year default does not apply. The organization's custom conversation retention period takes over only if it is shorter than 30 days, so a one-year setting leaves the 30 days in force.

A job that copies transcripts from `GET /v1/compliance/apps/sessions/local/{session_id}/messages` therefore has to run within 30 days of capture, or within the custom period if that is shorter.